**How long does a page cursor for local session messages stay valid in the Compliance API? I assumed each new page resets the clock.**

It doesn't reset. Cursors on `GET /v1/compliance/apps/sessions/local/{session_id}/messages` expire 24 hours after the first page of the walk, meaning the sequence of paged requests through one session's transcript. A walk that began on Monday at 09:00 has expired cursors from Tuesday at 09:00, even if its latest page was fetched on Monday evening.

So when you set a session aside, for instance after a 503, and come back on a later run, omit the `page` parameter and read that session from the start. An immediate backoff retry of a transient 503 is different: there you keep the same `page` value.